CLAUDE.md, the configuration file that gives Claude Code project-specific context, can be placed in three kinds of location, according to Anthropic's November 2025 guide. In the repository root, it is shared with the team. In parent directories, it serves monorepo setups. In the user's home folder, it applies universally across all projects.